A redirect URI mismatch during OAuth sign-in to a Model Context Protocol (MCP) server can come from the Claude Code version. One release sent the callback as `http://127.0.0.1:PORT/callback`, so servers requiring an exact match with a registered `http://localhost:PORT/callback` refused the login. Two fixes exist: upgrade, or register the `127.0.0.1` form with the server for the time being. The affected release was v2.1.229, and `localhost` returned in v2.1.231.